**We already know InfoTrack does registry searches. What does its Claude plugin expose for reviewing contracts, and what are the exact tool names?**

Contract review accounts for five tools in the InfoTrack plugin for Claude. One is a "create" tool for a contract review. The other four are "get" tools, whose names refer to a review's status, its result, its report link and a contract summary.

```
contract_review__create-contract-review
contract_review__get-contract-review-status
contract_review__get-contract-review-result
contract_review__get-contract-review-report-link
contract_review__get-contract-summary
```

Watch the punctuation when writing these names. After the `contract_review__` prefix the words are joined by hyphens, whereas the InfoTrack plugin's other tools use underscores throughout.